An enterprise architect at an insurance company has two demands on one system. Core actions in Zoom must run the same way every time, and employees also want an AI helper that adapts to what they ask. She is unsure whether she has to pick one approach.

She does not. The `zoom-general` skill in the partner-built Zoom plugin for Claude routes enterprise AI architecture with a stable core plus an adaptive AI layer to a hybrid, written `zoom-rest-api + zoom-mcp`. The work is divided: APIs run the core system actions, and MCP exposes curated AI tools and context. The skill's guardrails say to prefer this hybrid routing whenever the user needs both stable automation and AI-driven interactions. Her design therefore puts the repeatable actions on Zoom's REST API and the AI helper on Zoom MCP.